A math tutoring service has a solver agent that works each problem alone and sometimes asks a second model for guidance partway through. Its team configuration uses the older format, with that consultant as the one entry. The developer wants to upgrade without turning the solver into a manager of other agents.

In Claude Managed Agents (beta), the consultant is an advisor. When a `coordinator` agent whose only entry was an advisor moves to `multiagent_20261001`, both `subagents` (delegation to other agents) and `workflows` (background runs of many agents) should be `{"type": "disabled"}`, because such an agent does its own work. The developer sends the whole block in one `agents.update()`; in this Python dictionary, `advisor_model` holds the advisor's model:

```python
multiagent = {
    "type": "multiagent_20261001",
    "advisor": {"type": "enabled", "model": advisor_model},
    "subagents": {"type": "disabled"},
    "workflows": {"type": "disabled"},
}
```

On Amazon Bedrock, neither this type nor advisor models are available.